A pending `wait` call does not correspond to an open request. In the async tools feature of the Claude Messages API, Claude calls `wait` when it has nothing to do or say until a slow tool's result arrives. The application then holds off on answering that call until the slow tool finishes. In the gap between the request that produced the `wait` call and the request that answers it, no Messages API request is open at all.